Twenty-five is the largest number of child threads that a Claude Managed Agents session can hold at once, whether they are active or idle. Threads used for an advisor model's consultations are not counted, and neither are those of a workflow run, the background execution of a program that runs many agents. The cap is a consideration when delegating to subagents in the multiagent orchestration beta, as is the rule that such delegation reaches only one level deep.